An engineering manager, Helen, watches a teammate press one button in a demo and asks what was just created and where it all lives. The button was **Staff the desk**, on the Setup tab of the research-desk workshop app from Anthropic's cwc-workshops repository, which is built on Claude Managed Agents.

The click creates a Skill (the desk's manual for pulling SEC data) and three more Agents: a financials extractor specialist, a risk analyst specialist, and a filing analyst that coordinates the two. It also creates a memory store named `desk-memory`, which holds the desk's long-term knowledge and is mounted into every session as a filesystem.

All of these resources are persistent and versioned. The local `desk.json` file records only their ids. To see the resources themselves, Helen follows the links on the Setup tab to the Claude Console.